**The `wrap-up` skill in launch-your-agent**

The GitHub repository anthropics/launch-your-agent is a reference implementation, not maintained, that helps a technical founder build on Claude Managed Agents (CMA) from inside Claude Code. Its `/launch-your-agent` skill does the building. A second skill, `wrap-up` (version 0.2.0), closes a build out or revisits it later. It refreshes the overview page, recaps every primitive the founder now owns (the CMA building blocks, such as a Session or a Deployment), shows the run log and live status, suggests 1–2 tailored next upgrades, and performs a hygiene sweep.

The skill is meant to run at the end of a `/launch-your-agent` build, or whenever the founder says "/wrap-up", "wrap up", "close it out" or "where do things stand with my agent".

It has one hard dependency, the `./my-agent/` folder that `/launch-your-agent` creates. Without that folder, Claude is told to say so, stop, and point the founder at `/launch-your-agent`. An `ANTHROPIC_API_KEY` in `my-agent/.env` is optional, though without one the wrap-up is describe-only and has no live status to show.

The output always follows the same order:

1. A congratulation of one or two sentences.
2. The refreshed overview page, opened in the founder's browser.
3. "Here's what you built", a primitives recap followed by the run log.
4. "Here's what's next".
5. The hygiene sweep.
6. One short closing line.

Running the skill a second time only refreshes the page and the tables, which makes it idempotent. Its role is to report and suggest. Design decisions are not reopened during a wrap-up, and any change goes through `/launch-your-agent` or a plain conversation afterwards.